A pending call is what remains when Python code walks out of the Claude API's beta tool runner loop before a tool has executed. The function does not run, and `runner.close()` is the call to make ahead of the `break` because of that leftover. Staying in the loop and supplying results through `runner.append_messages(message, tool_results)` is no alternative, since the function executes afterward anyway. To decline and continue, gate inside the tool function and return a "user declined" result.

```python
runner.close()
break
```